An IT administrator named Grace tightened her company's Claude Code configuration last week. Now developers are filing tickets saying that they can no longer tell Claude to keep going until the tests pass. She never meant to touch that ability and goes looking for the cause.

The developers mean `/goal`, the command that sets a completion condition and keeps Claude working until a model judges it met. Its evaluator is part of the hooks system, so hook restrictions switch it off. `/goal` is unavailable in either of these cases:

- `disableAllHooks` is `true` after settings precedence applies. The value that counts is the final, effective one.
- `allowManagedHooksOnly` is set in managed settings.

Grace should look at the managed settings for `allowManagedHooksOnly` and work out the effective value of `disableAllHooks`. While either condition holds, the developers can't use `/goal`, and she has to weigh the restriction against the command.